The point at which an encryption key gets checked differs between two platforms that the Anthropic Terraform provider can use. On Claude Platform on AWS, the act of attaching the key to a workspace performs the check, so you declare `anthropic_external_key` and attach it. On the Claude API, validation comes earlier: apply `anthropic_external_key` by itself, validate the key, and attach afterward. Both platforms attach through the same argument, `external_key_id` on the `anthropic_workspace` resource.